Henrik works on an IDE for embedded developers. It writes out a Claude Code plugin tailored to whichever compiler toolchain the user has selected, and his support notes currently tell people to reinstall the plugin by hand after each switch.

A `command` plugin source is meant for this case, where a tool installed on the user's machine produces the plugin directory. In the marketplace's `marketplace.json`, the entry names a shell command that prints the directory's absolute path as one line and exits 0:

```json
{
  "name": "formatter",
  "source": {
    "source": "command",
    "command": "my-tool claude-plugin-path",
    "timeout": 120
  }
}
```

Claude Code runs the command when the user installs or updates the plugin, and again once per session. Henrik's users therefore get the IDE's changed output without reinstalling. Administrators can turn these sources off with `disableCommandPluginSources`.